# Worked example: resolving MCP tool settings

An `mcp_toolset` is the `tools` entry that configures one remote Model Context Protocol (MCP) server's tools in the Claude Messages API's MCP connector (beta). Settings can be written at two levels: `default_config` covers the whole set, and `configs` maps individual tool names to configuration objects. Both levels accept `enabled` (system default `true`) and `defer_loading` (system default `false`). A deferred tool's description is held back from the model at first, for use with the tool search tool.

To resolve a field for a given tool, look in `configs` first, then `default_config`, then the system default. Repeat this for each field separately.

```json
{
  "type": "mcp_toolset",
  "mcp_server_name": "google-calendar-mcp",
  "default_config": {"defer_loading": true},
  "configs": {"search_events": {"enabled": false}}
}
```

For `search_events`, `configs` supplies `enabled: false`. It says nothing about `defer_loading`, so `true` comes from `default_config`. Any other tool gets `enabled: true` from the system default and `defer_loading: true` from `default_config`.

The second case starts from an allowlist, where tools are off unless named:

```json
{
  "type": "mcp_toolset",
  "mcp_server_name": "google-calendar-mcp",
  "default_config": {"enabled": false, "defer_loading": true},
  "configs": {
    "search_events": {"enabled": true, "defer_loading": false},
    "list_events": {"enabled": true}
  }
}
```

| Tool | `enabled` | `defer_loading` |
| --- | --- | --- |
| `search_events` | `true` (`configs`) | `false` (`configs`) |
| `list_events` | `true` (`configs`) | `true` (`default_config`) |
| All others | `false` (`default_config`) | `true` (`default_config`) |

Two tools end up enabled, and only `list_events` among them is deferred.